**Why a removed Slack channel can return to Claude Tag**

A Slack channel that was taken out of Claude Tag can be set up again, under a new identifier, the next time Claude uses it. The reason is that the channel's own `enabled: false` is one of the stored settings that get deleted, which puts the channel back to inheriting. An organization that wants Claude kept out of a channel therefore cannot rely on Remove Slack Channel in Anthropic's beta Organization API:

```
DELETE /v1/organizations/claude_tag/slack_channels/{id}
```